**Q: Reading the usage dashboard sample in the Zoom plugin for Claude. I assume it breaks in January, when "last month" would come out as month 0?**

It doesn't break. The `getUsageDashboard()` example in the plugin's Minutes Calculation for Billing guide treats January as a special case, rolling back to December of the prior year:

```javascript
const month = now.getMonth() + 1;
const daysInMonth = new Date(year, month, 0).getDate();

const prevMonth = month === 1 ? 12 : month - 1;
const prevYear = month === 1 ? year - 1 : year;
```

The `+ 1` makes `month` 1-based, so January is 1. The number of days in that month comes from `new Date(year, month, 0).getDate()`. When `month` is 1, `prevMonth` becomes 12 and `prevYear` drops by one; otherwise the year stays the same and the month drops by one.